`baa_confirmation_required` sends you from the Claude Admin API to the Claude Console. It means that your organization has a Business Associate Agreement (BAA), and it can answer either a request that attaches a customer-owned Amazon S3 bucket or a Create Workspace request with the bucket included. To resolve it, turn on Enterprise Frontier Safeguards (EFS, beta) in the Claude Console and select the checkbox about protected health information. When the code answers a Create Workspace request, no workspace is created.